Deployment of an Agent Skill in an enterprise goes through the Skills API (`/v1/skills`), part of the Claude API. Uploading a Skill there gives it workspace-wide access. The same stage includes a piece of record keeping: document the Skill in the organization's internal registry, noting its purpose, its owner, and its version. Sharing works differently on Claude Models on Google Cloud (Anthropic managed).